# Reading benchmark results after unblocking a Claude Fable 5.1 lead agent

**What the team observed.** An engineering group changed its coding agent so that Claude Fable 5.1, acting as lead (the delegating model), could continue while its subagents (delegated helpers) ran. Reviewing transcripts, they found many runs in which the lead launched a subagent and then waited for it. One engineer proposed reverting the change.

**First check: is the harness complete?** Three components have to be present for the lead to keep working:

1. The tool that starts a subagent returns immediately.
2. Each subagent's result reaches the lead in a later `user` message when it is ready.
3. The lead has a separate tool that it can call to wait for a result.

The first item deserves a close look. If the starting tool does not respond until the subagent finishes, the lead never gets the chance to do other work, and the waiting in the transcripts is caused by the harness rather than chosen by the model.

**Second check: is waiting itself a fault?** With all three components in place, it is not. Claude Fable 5.1 still often waits even when it is allowed to proceed. The speedup is produced by the other runs, where it carries on with different work.

**Third check: is the right number being compared?** The expected effect on coding tasks is a lower *average* time to completion, with quality, token usage and cost remaining similar. The team should therefore compare mean completion time across the whole task set. Individual transcripts can show no saving, and flat token or cost figures match what this design is expected to deliver.